**`anthropic-version` on `GET /v1/organizations/analytics/cost_report`**

`anthropic-version` is an optional string header on the Claude API's Get Cost Over Time endpoint, a legacy cost report for organizations on a Claude Enterprise plan. Anthropic's curl example sets it to `2026-10-21`:

```bash
curl -G https://api.anthropic.com/v1/organizations/analytics/cost_report \
    -H 'anthropic-version: 2026-10-21' \
    -H "Authorization: Bearer $ANTHROPIC_API_KEY" \
    -d 'starting_at=2026-09-01T00:00:00Z'
```

The header may be left out on this endpoint. An API key with the `read:analytics` scope is still required. New integrations are directed to `GET /v1/organizations/analytics/cost` rather than this report.